Yusuf is prototyping a recipe-tagging script in Python on his laptop. He has already logged the gcloud CLI in and has the right role on his company's Google Cloud project, and he wonders how the script itself will prove to Google who he is.

For Claude Models on Google Cloud (Anthropic managed), the SDK client, `AnthropicGoogleCloud` in Python, gets its Google access token from Application Default Credentials (ADC). ADC is a separate sign-in from the gcloud CLI's own login, so Yusuf still has this step to do. For local development he runs:

```bash
gcloud auth application-default login
```

To check that ADC works, he runs:

```bash
gcloud auth application-default print-access-token
```

No Anthropic API key is involved, because this service doesn't use API keys.